An architecture studio wants a small command-line tool for the project briefs it shares with Claude, with commands to add, show, inspect, remove and fetch. The developer needs to know which Python call sits behind each one.

All five map to Files API methods on `client.files` (Python SDK 0.124.0 or later, no beta header):

```python
from pathlib import Path

client.files.upload(file=Path("report.pdf"))
client.files.list()
client.files.retrieve_metadata("file_011CNha8iCJcU1wXNR6q4V8w")
client.files.delete("file_011CNha8iCJcU1wXNR6q4V8w")
client.files.download("file_011CNha8iCJcU1wXNR6q4V8w")
```

The last three, `retrieve_metadata`, `delete` and `download`, take the file ID string as their argument. The fetch command has a limit: `download` succeeds only for files that the code execution tool or skills created, so it cannot return the briefs that the studio uploaded. Upload, list and delete are free, while content used in messages is billed as input tokens. Amazon Bedrock and Google Vertex AI do not offer the Files API.